**A note to a new teammate who is writing a first Claude prompt**

You asked how we write prompts for the support-reply feature on the Claude API. Four habits cover most of it, and all four apply to current Claude models, including Claude 4.6 and later models and Claude Haiku 4.5.

Start the system prompt with a role, a statement of the part Claude plays. It focuses both behavior and tone on our use case. One sentence, such as "You are a support agent for a bicycle shop," already makes a difference.

Next, say why each instruction exists. "Keep replies short" gives Claude a rule, while "Keep replies short, because customers read them on a phone" gives it the goal as well. Claude can generalize from an explanation, and knowing the motivation helps it deliver more targeted responses.

When you care about the format, tone or structure of a reply, show it. Sample replies in the prompt, a technique called few-shot or multishot prompting, are one of the most reliable steering tools we have. A few carefully written ones improve accuracy and consistency.

By then your prompt mixes instructions, context, examples and the customer's message, which changes every time. That mixture is where XML tags help most. Give each kind of content its own tag so Claude can parse the prompt unambiguously and is less likely to misinterpret it:

```xml
<context>Customers read our replies on a phone.</context>
<instructions>Answer the customer's message in a short reply.</instructions>
<input>{{CUSTOMER_MESSAGE}}</input>
```

The `{{CUSTOMER_MESSAGE}}` placeholder marks the variable input that our code fills in.